**Post-incident review: the rollout that tried to do everything in one apply**

*Context.* A platform team on the Claude API adopted the Anthropic Terraform provider (`anthropics/anthropic`, in beta) and wrote one configuration that created a workspace and then placed an agent and an environment inside it.

*Why it could not work.* The provider signs in before it builds a plan, and the credential it signs in with determines the workspace it acts in. At sign-in time the new workspace did not exist, so no credential could act there. A single `terraform apply` therefore cannot both create a workspace and manage Managed Agents resources in it.

*What changed.* The team split the code in two. The first configuration holds organization resources: `anthropic_workspace`, `anthropic_workspace_member`, `anthropic_service_account`, `anthropic_federation_issuer` and `anthropic_federation_rule`. The same family also offers `anthropic_workspace_service_account`, `anthropic_federation_rule_workspace` and `anthropic_external_key`, and the Terraform Registry lists further types and the data sources. The second configuration holds the agent and environment and runs under a credential for the new workspace.

*Credentials for the second run.* Engineers at a terminal obtain one with `ant auth login --profile <new name> --workspace-id <id>`. The pipeline uses a federation rule that the first configuration creates for the workspace. A rule alone is incomplete: the first configuration must also add the rule's service account to the workspace with `anthropic_workspace_service_account`.

*Guardrail added.* The second configuration names its workspace, which makes the provider stop if the credential acts anywhere else:

```hcl
variable "organization_id" {
  type = string
}

variable "workspace_id" {
  type = string
}

provider "anthropic" {
  organization_id = var.organization_id
  workspace_id    = var.workspace_id
}
```